Migration work applies in full when a Claude API workload moves to a newer model, including when the only motive is a smaller bill. It has three parts. Handle the breaking changes that the new model brings. Run the prompt audit again, meaning the review of prompts, skills and tool descriptions. Then repeat the effort sweep, which tests the workload at several effort settings, and begin that sweep from the new model's default effort.